**`CORS requests are not allowed for this Organization`**

A Claude API 401 whose message opens with `CORS requests are not allowed for this Organization` doesn't mean the credential is bad. Two things combine to cause it. The request carries an `Origin` header, which browsers add, and a setting on your organization or workspace blocks requests that come directly from a browser. Nothing you alter in the browser request resolves the error, so send the request from your own back end.